Planning a language port of his own, an open-source maintainer wants to know how someone else broke such a job into stages for AI agents.

Anthropic described the sequence Jarred Sumner used to port Bun from Zig to Rust with dynamic workflows in Claude Code, runs in which Claude coordinates parallel subagents. One workflow mapped the right Rust lifetime for every struct field in the Zig codebase. The next wrote every `.rs` file as a behavior-identical port of its `.zig` counterpart, with hundreds of agents working in parallel and two reviewers on each file. A fix loop then drove the build and the test suite until both ran clean. After the port landed, an overnight workflow addressed unnecessary data copies and opened a PR for each one for final review. The port was not yet in production when Anthropic wrote this on May 28, 2026.